Runners using a marathon-coaching app sometimes see each training plan twice: the version that streamed in, then the finished copy appended underneath. The Python service treats the two as separate messages.

They are one message. In Claude Managed Agents (beta), event deltas preview an `agent.message`, and the buffered `agent.message` that arrives after the model request completes has the same `id`. That buffered event is the record, so it replaces the preview and closes it. With the Python SDK, pop the snapshot from the `previews` dictionary (keyed by event ID) and pass it to the helper with the buffered event:

```python
case "agent.message":
    preview = accumulate_managed_agents_event(
        previews.pop(event.id, None), event
    )
    text = "".join(block.text for block in preview.content)
```

Render `text` in place of the streamed copy. This also restores any ending the preview lacked, since the server might shed deltas under load.